# Objectives and measurement in the campaign-plan skill

According to the campaign-plan skill in Anthropic's Marketing plugin, every campaign should be built on a five-part framework: Objective, Audience, Message, Channel, and Measure. Objective comes first, and the skill's instruction is to "Define what success looks like before planning anything else."

Five types of objective are named, each with its own measures. Awareness means increasing brand or product visibility, and it is measured by reach, impressions, and share of voice. Consideration means driving engagement and education, tracked through content engagement, email signups, and webinar attendance. Conversion is the generation of leads or sales, counted in signups, demos, purchases, and pipeline. Retention re-engages existing customers and is judged by churn reduction, upsell, and NPS (Net Promoter Score). Advocacy turns customers into promoters, with referrals, reviews, and UGC (user-generated content) as its measures.

Good objectives, the skill holds, are SMART, which stands for Specific, Measurable, Achievable, Relevant, and Time-bound. Its example reads: "Generate 200 marketing qualified leads from mid-market SaaS companies in North America within 6 weeks of campaign launch."

The objective carries through to the Success Metrics section of the campaign brief that the skill produces, where KPIs (key performance indicators) are aligned to it. That section sets one primary KPI with a target number and 3-5 secondary KPIs. It also states how each metric will be tracked and recommends a reporting cadence. Where a product analytics tool is connected, the skill tells Claude to reference any available historical performance benchmarks to inform the targets.